**Is outbound identity federation on by default in AWS?**

*I figured any AWS account can mint STS identity tokens out of the box, so I can go straight to the Claude Console. Am I skipping something?*

Yes, one step comes first. Using STS tokens for Workload Identity Federation (WIF) with the Claude API depends on **Outbound web identity federation**, a flag set at the AWS account level. It is off by default, so someone has to turn it on. In the AWS console, open **IAM**, choose **Account settings**, and enable **Outbound web identity federation**. If you prefer a script, this command does the same with Python and boto3:

```bash
python3 -c "import boto3; boto3.client('iam').enable_outbound_web_identity_federation()"
```